`client.beta.organization.invites` is the Python SDK accessor for invitations to an Anthropic organization. The Claude Admin API treats invites as their own resource at `/v1/organizations/invites`, apart from the members kept at `/v1/organizations/users`. Three operations are supported: `create`, `list` and `delete`. The `ant` CLI offers the same three under `ant beta:organization:invites`, where `--limit` on the list caps the number of results.

```python
for invite in client.beta.organization.invites.list():
    print(invite)
```